# How to set a 5% tool search threshold in the TypeScript Agent SDK

This procedure connects a Claude Agent SDK agent, written in TypeScript, to a remote MCP server with many tools. Tool search, the feature that loads tool definitions on demand, is set to start at a custom threshold.

1. Register the server under `mcpServers` with `type: "http"` and its URL.
2. Pre-approve all of that server's tools with the wildcard `mcp__enterprise-tools__*` in `allowedTools`.
3. Put `ENABLE_TOOL_SEARCH` in the `env` option of `query()`. The form `auto:N` works like `auto` but replaces the 10% threshold with your percentage. With `auto:5`, tool search activates when the deferrable definitions reach 5% of the context window, and lower numbers activate it sooner.
4. Spread `...process.env` into `env`. In TypeScript, `env` replaces the subprocess environment, so inherited variables are lost without the spread. The Python SDK differs here, because it merges `env` on top of the inherited environment.
5. Wrap the loop in try/catch, since a single-shot `query()` throws after it yields an error result.

```typescript
import { query } from "@anthropic-ai/claude-agent-sdk";

try {
  for await (const message of query({
    prompt: "Find and run the appropriate database query",
    options: {
      mcpServers: {
        "enterprise-tools": {
          type: "http",
          url: "https://tools.example.com/mcp"
        }
      },
      allowedTools: ["mcp__enterprise-tools__*"],
      env: {
        ...process.env,
        ENABLE_TOOL_SEARCH: "auto:5"
      }
    }
  })) {
    if (message.type === "result" && message.subtype === "success") {
      console.log(message.result);
    }
  }
} catch (error) {
  console.log(`Session ended with an error: ${error}`);
}
```

Replace `https://tools.example.com/mcp` with the URL of your own MCP server before running. A successful run prints the result text to the console.